A customer-survey product analyzes responses in overnight Claude Message Batches. When an analyst opens a report that paused halfway, the developer wants to finish it immediately with a direct call to `/v1/messages`. In testing, some of those calls fail with `resumption_token_unusable`.

Resumable Messages (beta, header `resumption-2026-10-08`) expects a turn to be resumed on the endpoint where it paused. Carrying it from a batch to `/v1/messages`, or the other way, might produce that error. The paused report should continue in a new batch, and the app should store each token together with the endpoint that issued it.

One case is ruled out entirely: a turn that sets `fallbacks` or `speed` (`Fallbacks` and `Speed` in the C# and Go SDKs) can't move to a batch.